A social media coordinator at a furniture retailer spends part of every Monday opening ad library sites in separate browser tabs to see what rival stores are promoting. She already does her planning in Claude and wonders whether the searching could happen there too.

Ad Library by Markifact covers this. It is a plugin listed in the Claude marketplace and made by Markifact, and its listing says it lets people search the Meta Ad Library and other ad libraries in Claude. The Meta Ad Library is the one that holds Facebook and Instagram ads. To start, she opens the plugin's marketplace page and chooses "Add to Claude", which opens in a new tab. After that, the ad library searches can be made from within Claude.